The phrase "or it has already been deleted" at the end of a project-related 404 from the Claude Compliance API points to a delete call. A log line reading `No project document found with the provided id, or it has already been deleted.` came from `DELETE /v1/compliance/apps/projects/documents/{document_id}`. One reading `No project found with provided id, or it has already been deleted.` came from `DELETE /v1/compliance/apps/projects/{project_id}`.